**Q: Our plant runs an MES that the Claude for Manufacturing plugin doesn't seem to know about. Is there a skill for that?**

Yes, the `custom-connector` skill covers that case. It is part of the Claude for Manufacturing plugin in the GitHub repository anthropics/claude-plugins-official, and its job is to get the plugin talking to a manufacturing system that has no vendor MCP, meaning no connector server shipped by the system's own vendor. It is meant for requests such as "connect our ERP," "we use SAP," "can you reach our MES," "set up a connector for this system," or "our system isn't supported." The plugin's README describes it as a reference implementation that is not actively maintained or monitored and is provided AS IS, without warranty.